A brewery's yearly script, which turns tasting notes into catalog copy, names `claude-opus-4-20250514`. The developer reviving it has heard that this model is gone and plans a minimal bump to Opus 4.1 to stay close to the original.

That bump lands on another unavailable model. Claude Opus 4, also called Opus 4.0, was retired on June 15, 2026, and Claude Opus 4.1 (`claude-opus-4-1-20250805`) was retired on August 5, 2026. Those dates apply to the Claude API, Claude Platform on AWS, Claude Models on Google Cloud (Anthropic managed) and Microsoft Foundry; Amazon Bedrock and Claude Models on Google Cloud (Google managed) follow their own schedules. For both retired models, the suggested replacement is Claude Opus 5.6. The Python script's model constant becomes:

```python
MODEL = "claude-opus-5-6"
```